**Rotating a secret versus renaming it**

Swapping in a fresh secret value is an ordinary edit on a Claude Managed Agents (beta) vault credential, but renaming the variable from `NOTION_API_KEY` to something else is not. The same split holds elsewhere. A new label is allowed through `display_name`, and an environment-variable credential (only that type) may change where its secret is substituted through `injection_location`. The MCP server address, the secret's name, the token endpoint and the client ID cannot be edited, because keys are immutable. Those fields are `mcp_server_url`, `secret_name`, `token_endpoint` and `client_id`.